The developer of a property-listings agent validates every tab identifier her own code creates. Reviewing the handler for changing tabs, she notices it never checks the identifier Claude sends. What if that value is empty or contains a newline?

It needs the same check. In the browser use tool (`browser_toolset_20260801`), the limits on a `browser_state` block (the application's tab report) also apply to the `tab_id` Claude passes to `switch_tab` and `close_tab`. The value must be non-empty, at most 4,096 characters, and free of control characters, including newlines, and of Unicode line or paragraph separators. The reason is that the API renders this input into the result text, as in `Switched to tab {tab_id}`.

When a call's `tab_id` violates these limits, answer with an error result: ordinary error text in `content`, `is_error: true`, and no `browser_state` block.